A manager at a regional logistics firm is about to move dispatch to a new scheduling system and wants a structured way to think through what might break. The tool for this is the risk-assessment skill, which belongs to the Operations plugin in Anthropic's GitHub repository anthropics/knowledge-work-plugins, in the file `operations/skills/risk-assessment/SKILL.md`. Its stated purpose is to "Systematically identify, assess, and plan mitigations for operational risks." That covers her three needs: finding the risks, judging them and planning how to reduce them.

The Operations plugin is designed primarily for Cowork, Anthropic's agentic desktop application, and it also works in Claude Code. She can install it with these commands:

```bash
claude plugin marketplace add anthropics/knowledge-work-plugins
claude plugin install operations@knowledge-work-plugins
```